Setting `CLAUDE_CODE_USE_VERTEX` to use Claude Code with Google Cloud's Agent Platform places you on the provider named Google Cloud (Google managed). In such a session `/import` and `/design-sync` are unavailable, as are Channels, server-managed settings, the analytics dashboard, and the deprecated Advisor, which turns off starting in January 2027. Features tied to a claude.ai sign-in, Remote Control and cloud sessions among them, are absent too.